**The `file_exists` grader in Claude Code plugin evals**

`file_exists` is a grader type, or pass/fail check, for Claude Code plugin eval suites run with `claude plugin eval` (v2.1.269 or later). It accepts `path`, a glob, and `exists`. The grader passes when some file that Claude created matches `path`. With `exists: false` the condition flips, and it passes when no created file matches. Only files created during the run are considered.

```markdown
---
type: file_exists
path: "*.json"
---
```